agri-mcp.tcit.cl is a connector listed in the Claude marketplace that lets Claude work directly inside a user's AGRI environment. AGRI is a cloud farm-management platform used by agricultural operations across Latin America. The listing sums up the connector's scope in one line: "Manage farm operations in AGRI: labor tasks, harvest, irrigation, inventory, purchasing and cost reports." An AGRI account is required to use it.